An engineer has designed a device that is implanted in the body and asks whether testing it in patients needs the federal agency's sign-off or only the hospital review board's.

The clinical-trial-protocol skill in Anthropic's anthropics/healthcare repository sorts device studies under 21 CFR 812 into two groups in its guidance for protocol Section 10.6. Significant Risk (SR) devices are implants, life-support devices, or devices of substantial diagnostic or therapeutic importance. They need a full investigational device exemption (IDE), meaning approval from both the FDA and the institutional review board (IRB), investigational labeling, annual FDA reports and safety reports. An implant falls in this group. Non-Significant Risk (NSR) devices are those that do not meet the SR criteria. They follow an abbreviated IDE with IRB approval only, though the FDA may audit. The skill's output is preliminary and is not an official FDA or IRB determination.